**Asking Claude about Microsoft 365 data**

The Microsoft 365 connector links one Microsoft account to Claude so that Claude can search, analyze, and act on Outlook email, calendar, and OneDrive files. With a work or school account it also reaches SharePoint and Teams. It is available on the Free, Pro, Max, Ultra, Team, and Enterprise plans.

Using it starts with an ordinary question that needs Microsoft 365 data. Claude detects which of the connector's tools it needs and retrieves the relevant content. Typical requests include:

- "Summarize email conversations about the product launch."
- "Review meeting notes from last week's leadership sync."
- "Schedule a 30-minute sync with the design team next Tuesday."
- "Find the Q4 strategic planning document in SharePoint."

Any prompt that names SharePoint or Teams, such as the last one, needs a work or school account. Requests that change something, such as scheduling the sync, rely on write tools, which are included with a personal account and must be enabled by an admin for a work or school account.

Long email threads are also within reach. Given "Summarize the email thread about the vendor selection process," Claude reads the thread and returns a summary with the key points and decisions.

Access follows your requests. Claude goes to Microsoft 365 when you ask it to, or when a scheduled task that you set up needs the data, and disconnecting the account at any time removes that access.

The connector can also be enabled or disabled for a single conversation. Click the "+" button in the lower left corner of the chat window, hover over "Connectors," find Microsoft 365 in the list, and toggle it on or off.